Faster bug resolution, smoother ticket workflows and data for engineering leaders are each matched to a specific feature in Anthropic's case study of a Claude-powered code review product. Bugs are resolved more quickly through one-click fixes. Tickets are handled through integrations with tools such as Jira and Linear. Leaders receive analytics dashboards along with reports that they can customize. The platform offering these features is CodeRabbit.